# Three projection scenarios in datapack-builder, compared

When a company's materials include projections, the datapack-builder skill in the investment-banking plugin of Anthropic's financial-services GitHub repository has Claude build scenarios for the Excel data pack. It describes three cases.

| Case | What it is | Basis |
|---|---|---|
| Management Case | The company's projections as provided | The company's source materials |
| Base Case (Risk-Adjusted) | Conservative adjustments to management projections | Company-specific risk factors |
| Downside Case | A stress test, optional but recommended for LBO (leveraged buyout) analysis | Industry cyclicality and company vulnerabilities |

The Management Case is clearly labeled as such. Claude is to extract all management assumptions, document growth rates, margin expansion and capital requirements, and note key drivers and sensitivities. Any "hockey stick" inflection, meaning a sudden sharp upturn in the forecast, is flagged as requiring skepticism.

The Base Case alters those numbers. Revenue growth takes a haircut that reflects execution risk and historical forecast accuracy, and margin expansion is moderated using industry benchmarks and operating leverage. Capex rises if growth depends on it, working capital is added if understated, and synergy realization is delayed if applicable, based on integration complexity. Each adjustment is documented with its rationale and supporting analysis.

The Downside Case models a revenue decline from recession risk or competitive pressure and assumes margin compression through volume deleverage and pricing pressure. It tests covenant compliance and liquidity and assesses downside protection.

An assumptions schedule documents the scenarios. It shows key assumptions by scenario (revenue growth, margins, capex %), the rationale for each adjustment, sensitivity analysis on key variables, historical forecast accuracy if available, and a comparison to industry benchmarks.